A quality systems administrator has defect records written in an earlier format and worries that they will be read as though every newer question had been answered. The claude-for-manufacturing plugin in the GitHub repository anthropics/claude-plugins-official deals with this in its contract for the nonconformance report (NCR), which stands at contract version 4. When a version 3 record lacks the version 4 fields, the `root-cause-capa` skill that consumes it degrades rather than blocks, and it does three things. It reads `qty_suspect`, the quantity of suspect parts, as possibly a minimum. It treats the escape, meaning parts reaching a customer, as not ruled out. It also says that the record predates those fields. The administrator can see which format a record follows from its required `contract_version` field, written as `contract_version: 4` in the contract's sample NCR.